**Q: We're moving our Claude API service off developer machines and onto a server that has an identity provider. Does `ant auth login` come along with it?**

No, set up Workload Identity Federation for that server instead. It is the authentication method to use for code that calls the Claude API from CI or from a server with an identity provider.

The `ant auth login` command of Anthropic's `ant` CLI opens a browser for you to sign in, and it is the recommended choice for local development. A sensible split is therefore for your engineers to keep signing in with the CLI on their own machines, while the deployed service and any CI jobs authenticate through Workload Identity Federation.